A newly appointed faculty lead of a family law clinic has three corrections in mind: his predecessor's name is still on record, an agency the clinic deals with is missing, and he wants to set who checks student work before it is sent.

These fall into three sections of the profile kept by the legal-clinic plugin, from Anthropic's anthropics/claude-for-legal repository. Clinic profile covers the clinic name, host school, faculty lead, active practice areas and case type limits. Jurisdiction covers the primary state, courts, agencies and the local rules path. Supervision style is either informal or a formal review queue, and a formal queue specifies who reviews what before it goes out.

He runs `/legal-clinic:customize` and picks a section. The skill makes one change at a time, so he takes the three corrections in turn.